**Finding when a Claude model retires on Agent Platform**

A team that needs to know how long a deprecated model such as Claude Opus 4.1 (`claude-opus-4-1@20250805`) stays available on Claude Models on Google Cloud (Google managed) should not rely on the Claude API schedule, since the two timelines may not match. Google decides the lifecycle dates for this offering. To look up the retirement date currently in effect, open the Google Cloud page named "Anthropic Claude models on Agent Platform".